**Worked example: a Claude Code subscriber moves onto usage credits**

Priya signs in to Claude Code with a subscription. While she stays within her included usage, she sets nothing for caching: Claude Code requests the 1-hour prompt cache TTL (time to live) for her main conversation automatically, in place of the 5-minute default.

One week she reaches her rate limits and runs `/usage-credits`, the command for purchasing additional usage beyond them. Now that she draws on usage credits, she wants to keep the hour-long TTL, so she opts in:

```bash
export ENABLE_PROMPT_CACHING_1H=1
claude
```

She accepts the trade-off that 1-hour cache writes are billed at a higher rate.

Later she decides that her main conversation and the requests outside it deserve different TTLs. Two variables handle that split. `CLAUDE_CODE_PROMPT_CACHE_TTL` picks the TTL for the main conversation, and `CLAUDE_CODE_SUBAGENT_PROMPT_CACHE_TTL` picks it for the requests outside it. Both override `ENABLE_PROMPT_CACHING_1H`, so the export left in her shell does not undo the new choice.

Three other variables touch the spending side of her sessions, and each activates with `1`:

- `DISABLE_COST_WARNINGS` disables cost warning messages. Priya leaves it unset because she wants to see them.
- `DISABLE_EXTRA_USAGE_COMMAND` hides `/usage-credits`. The variable's name differs from the command's name, which is easy to miss when searching a configuration.
- `DISABLE_UPGRADE_COMMAND` hides `/upgrade`.

If `/usage-credits` or `/upgrade` ever disappears from her sessions, those last two names are what she checks in her shell profile and under the `env` key of her settings file.